**Q: Managed Agents session create is rejected when I attach a memory store. Self-hosted environment, Claude Platform on AWS. Bug?**

That's expected behavior. On Claude Platform on AWS, a Managed Agents session that runs on a self-hosted environment cannot attach memory stores. The rejection comes at session creation, which is the failure you're seeing.

The restriction depends on the environment type. Sessions on cloud environments attach memory stores as usual on Claude Platform on AWS. You have two ways forward: run the session on a cloud environment if it needs a memory store, or stay on the self-hosted environment and create the session without one. This is among the three Managed Agents differences between Claude Platform on AWS and the first-party Claude API.